Among the response headers that the Claude API sends back, `anthropic-workspace-id` reports the workspace that the request's API key or access token resolved to. It sits beside `request-id` and `anthropic-organization-id`, and its value is a workspace ID with the `wrkspc_` prefix. The default workspace is no exception: when a credential resolves there, the header holds the default workspace's ID.

```http
HTTP/1.1 200 OK
request-id: req_018EeWyXxfu5pfWkrYcMdjWG
anthropic-organization-id: 0d0e7a3b-52f1-4c7e-9a51-3f6f2f7c1b9e
anthropic-workspace-id: wrkspc_01JwQvzr7rXLA5AGx3HKfFUJ
```